# Code review: removing Web Search from the Claude tab only

**Goal of the change:** in Claude Desktop on third-party (3P), take Web Search out of the Claude tab and keep it in Code sessions. The proposed value for `disabledBuiltinTools`:

```json
[{ "tool": "WebSearch", "surfaces": ["claude"] }]
```

**The object is right.** An entry written as an object with `surfaces` removes a web tool from one part of the app. `"claude"` means the Claude tab, and `"code"` means Code sessions.

**Blocking: the list holds nothing but objects.** When every entry is an object, a Claude Desktop version earlier than 19.9903.0 turns off every built-in tool. Add one plain name. `mcp__none__none` matches no tool, so it has no other effect:

```json
[{ "tool": "WebSearch", "surfaces": ["claude"] }, "mcp__none__none"]
```

**Check device versions before merging.** Objects need Claude Desktop 19.9903.0 or later. An older version skips the object, and Web Search stays on in every part of the app. Hold the change until devices run that release.

**Terminal users.** If developers sign in to the Enterprise Admin Console organization from Claude Code, Claude Code 2.1.358 and earlier in a terminal skip all objects. Removing the tool there takes the plain name `"WebSearch"`, and the plain name removes the tool everywhere.

**Before anyone copies this pattern.** Only `WebSearch`, `WebFetch` and single-site entries such as `WebFetch(domain:example.com)` accept `surfaces`. An object that names any other tool removes that tool everywhere, and the app reports a configuration warning. The same happens when `surfaces` contains neither `"claude"` nor `"code"`. An object for `WebFetch` has no effect while Web Fetch is routed through the organization's own MCP server, and in that setup Web Fetch stays on in every part of the app.